# Troubleshooting: no thinking content in `ThinkingBlock` outputs (Python Agent SDK)

**Symptom.** An app built on the Python Agent SDK turns on extended thinking through the `thinking` option of `ClaudeAgentOptions`, runs on Claude Opus 4.7 or a later model, and receives no thinking content in its `ThinkingBlock` outputs.

**Cause.** A field named `display` decides how thinking text comes back, either `"summarized"` or `"omitted"`. From Claude Opus 4.7 onward the API default is `"omitted"`, so a configuration that leaves `display` out returns no thinking content.

**Fix.** Ask for the summarized form explicitly:

```python
from claude_agent_sdk import ClaudeAgentOptions

options = ClaudeAgentOptions(
    thinking={"type": "adaptive", "display": "summarized"}
)
```

**Check where the field is placed.** `display` has the type `ThinkingDisplay` and is optional. It belongs to two of the three `ThinkingConfig` variants, `adaptive` and `enabled`. The `disabled` variant carries `type` and nothing else, so `display` has no place in it.

**If changing `display` has no effect.** Look at the provider and the model together. On providers such as Amazon Bedrock and Google Cloud's Agent Platform, Claude Code doesn't pass `display` for earlier models that it recognizes. That group is Opus 4.6, Sonnet 4.6, Haiku 4.5 and earlier models. They use their default, whichever value the app wrote in its thinking configuration. An app that runs Sonnet 4.6 on Amazon Bedrock therefore cannot select `"summarized"` or `"omitted"` through this field.